**The `TOOLS` list of the MongoDB fraud review agent**

`TOOLS` is the Python list of custom tool definitions in the Claude Cookbook fraud review agent, which runs on Claude Managed Agents with MongoDB Atlas as its data store. It holds six entries, each with `"type": "custom"`:

- `verify_mandates`
- `get_transaction`
- `hybrid_search_similar_frauds`
- `detect_fraud_ring`
- `record_decision`
- `escalate`

The first five are data tools mapped to host-side functions in the `HANDLERS` dict. `escalate` is deliberately missing from `HANDLERS`, since calls to it are routed to a human reviewer rather than to a handler.